Some skill and plugin content reaches users of Claude Desktop on 3P (third-party mode) unscanned even with security scanning on. Marketplace plugins, skills kept in `.claude/skills` folders and whatever was saved before scanning began are skipped. So are files changed by another route, a Code session for example, and files named as PDFs, Office files, databases, lock files or most media types. Most programs and archives, along with files such as `.docm`, also go unscanned, and these bring a caution. These are the gaps in the scan enabled by `skillScanningEnabled`, available since version 3.1623.0.